**I'd like our service to print the Claude SDK version when it boots. What's the attribute in Python?**

It's `anthropic.__version__`. The Anthropic Python SDK exposes its version on the package, so two lines at startup do the job:

```python
import anthropic

print(anthropic.__version__)
```

The value is the version being used at runtime, meaning the one this Python process is actually running, which can differ from the one you believe you installed. That makes it useful after an upgrade, when missing features likely mean the environment is still on an older release. The major number also tells you something about your Claude API traffic, because each major version of the SDK uses the API version that was current at its release. Version 2.0.0 is the first to use `2026-10-21`.